A head of platform at a travel company supports six teams that each want an assistant in their own chat channel, with different instructions and different systems. Building six separate assistants is out of the question.

Claude Tag, which runs Claude inside Slack, addresses this with bundles. A bundle is a packaged set of instructions, tools, and access scoped to one team's use case, and it can be dropped into a single Slack channel. In Anthropic's case study on Carvana, bundles were the feature that sold Alex Devkar, the car retailer's SVP of Engineering and Analytics. "Bundles are one of Claude Tag’s most valuable capabilities," he said, because they let Carvana tailor instructions, tools, and access to how each team works. Devkar also valued that Anthropic handles hosting, authentication, and the underlying infrastructure.